A Zoom App's backend obtains its access token at first install by trading two values: the `code_verifier` and a code that Zoom delivers to the app's redirect URI as `?code=...`. Zoom sends that code after the user clicks "Add" in the Marketplace, lands in a browser on `https://zoom.us/oauth/authorize` with `client_id` and `code_challenge` parameters, and clicks "Allow". The Zoom Apps architecture reference in the partner-built Zoom plugin (Anthropic's knowledge-work-plugins GitHub repository) calls this initial-install sequence Web OAuth.